**When command hooks stay**

Command hooks, which run a shell command or script, "still have their place" in Claude Code plugins, according to the plugin-dev hook migration guide, even though the guide mostly covers moving to LLM-evaluated prompt hooks. It names three cases. One is validation that is purely mathematical or deterministic. Another is integration with external tools that provide yes/no answers, such as a security scanner. The last is very fast checks, under 50ms, where performance is critical and the logic is simple.